Following some notes she wrote a while ago, a systems integrator named Freya calls a Zoom operation by name and is told that it can't be found. The message reads `-32602 Can not found tool: ... in this MCP Server`.

According to the zoom-mcp runbook in the partner-built Zoom plugin, part of Anthropic's knowledge-work-plugins repository, this error likely means the wrong endpoint surface or the wrong tool name. A tool is a named operation on an MCP server, and the plugin works with more than one server. For example, the runbook expects `search_meetings` on the Zoom MCP server and `get_file_content` on the dedicated Zoom Docs server.

The fix is to re-run `tools/list` and use the current tool names for the active MCP server. Freya does that and replaces the name in her notes with one from the returned list.